A workspace-level Claude Tag setting applies in every channel of that Slack workspace that doesn't set its own value. Instructions work differently: a channel's instructions are added to the workspace's instructions and don't replace them. Claude Tag settings control Claude's behavior in Slack, and Claude Enterprise organizations can change them with the Claude Tag API, which is in beta.